An MCP server's operator has told Grace, an integrations developer at a travel company, that token renewals should name the target resource and the permissions being requested. She looks for a place to put these two values in her Terraform configuration.

The `anthropic_beta_vault_credential` resource of the Anthropic Terraform provider has two optional strings for this in its `auth.mcp_oauth.refresh` block. `resource` is the OAuth resource indicator, and `scope` is the OAuth scope for the refresh request. `resource` comes with a warning: it cannot be updated in place, and changing it destroys and re-creates the credential resource. Grace double-checks that value before she creates the credential. She adds both lines next to the block's required arguments, which are `client_id`, `refresh_token_wo`, `token_endpoint` and `token_endpoint_auth`.

```terraform
resource = "https://example-server.modelcontextprotocol.io"
scope    = "example_scope"
```